Preserved thinking on the Claude API involves a check, run by some models, that binds every thinking block to the conversation that produced it. On those models, editing `system`, `tools` or earlier messages invalidates the model's earlier reasoning, and these are the same edits that restart the prompt cache. One discipline covers both risks: keep `system` and `tools` fixed for the session and treat `messages` as append-only. The set of checked models changes with releases.